`command` is the required attribute of `sessionStatusLine` in Claude Desktop on 3P (since 4.4212.0). It is the full local path to the status line program, which users must not be able to change. On macOS and Linux it is a program or an executable script starting with `#!`; the file and every parent folder must be owned by root and not writable by group or others, and it cannot be under `/home`, `/net` or `/Volumes`. On Windows it is an `.exe`, `.ps1`, `.cmd` or `.bat` file under a Program Files folder on the Windows drive. Otherwise it does not run, and the log says why.